"Don't think" instructions should be deleted from prompts once Claude Sonnet 5.5 runs with `between_tools`, the Claude API thinking type that drops up-front thinking:

```json
{"thinking": {"type": "between_tools"}}
```

Leaving such wording in place has a side effect. Claude Sonnet 5.5 becomes more likely to write internal XML tags into the output that users see. When migrating an integration that had thinking off, search its prompts for any line telling the model not to think and remove it.